Aisha tracks software spend at a biotech company on Claude's Enterprise plan. Her monthly chart shows messages and tokens for delegated Claude tasks falling for three weeks, yet the research teams say they use Claude more than ever.

The dip lines up with members moving to the unified Claude experience, which brings Chat and Claude Cowork together on Enterprise plans. For members who have it, both the admin dashboard in claude.ai and the Analytics API (Enterprise plan only) report chat and Cowork usage under `Chat and Cowork unified` instead of under Chat or Cowork.

When adding up Claude Cowork spend, tokens, or messages, Aisha has to include `Chat and Cowork unified`; otherwise the Cowork numbers will seem to drop as members move over. She adds that category to her chart. For headcount she does not add products together and uses the overall active users figure.